**"Did you really send this?" from Claude Sonnet 5.5**

A user types a correction while an agent is working, and Claude Sonnet 5.5 ignores it or asks the user to confirm it, explaining that a tool result contained text pretending to be from them. Check where the application put that correction. Placement within a `tool_result` block can provoke the reaction, and so can a mid-conversation system message set right after a tool result. The underlying cause is the model's trained resistance to indirect prompt injection: harmful instructions that arrive in tool output and other material it reads while working.